The `/pre-meeting` skill in Anthropic's Claude for Financial Advisors plugin says that Zocks, its example meeting-intelligence tool, has no household object. A household there is just "the people who usually meet together." The skill therefore makes the CRM's household record the book of record and uses the meeting-intelligence tool only to color it. Claude is told to reconcile what a meeting extraction says against the CRM, and not to treat any single meeting's extraction as authoritative.